**Finding out whether the courier's service is the slow part**

Sunil's shop assistant has a `track_parcel` function that calls a courier's web service and then formats the result. His traces show that the function is slow, but not whether the delay comes from the courier or from his own code.

When the Claude Python SDK's tool runner, `client.beta.messages.tool_runner()`, executes the function with OpenTelemetry tracing on, the run gets a span, one timed step in the trace, named `anthropic.custom_tool_use track_parcel`. If HTTP client instrumentation is installed as well, the web call made inside the function gets its own span underneath that tool span.

Sunil installs HTTP client instrumentation in his application and compares the two durations: the child span is the courier call, and the remainder of the tool span is his own work. SDK tracing is in beta, so span names and attributes can change between versions.